`messages` is the parameter of `client.messages.create` that carries the conversation history when you call Claude through Google Cloud's Vertex AI with the Anthropic Python SDK. It represents the back-and-forth between you and Claude, just like a chat application does. There are two types of messages. User messages hold content written by humans that you want to feed into Claude, and assistant messages hold content that Claude generated and sent back to you.

```python
messages=[
    {
        "role": "user",
        "content": "What is quantum computing? Answer in one sentence"
    }
]
```

This example contains a single user message.